**The Claude Java SDK and unsupported schema constraints**

The Claude Java SDK doesn't transform schemas for structured outputs. Most other Claude SDK helpers remove unsupported constraints such as `minimum` or `maxLength` and move them into field descriptions, but the Java SDK handles them differently. It has local schema validation, a check that runs without sending a request, and that check rejects unsupported constraints.